Generic guesses and answers based on how a business actually operates are the two outcomes contrasted in one Claude marketplace listing. The listing promises the second kind, saying that answers can be grounded in the way the business really runs. The plugin making that claim is Within, which brings an organization's processes and operational knowledge into an AI assistant.